**Predicting what the model receives from a five-message request**

To plan prompt caching, it helps to compare a request as sent with what the Claude API processes. In the pair below, only the assistant lines differ.

As sent:

```text
User:      What's the weather in Paris?
Assistant: [thinking 1] [tool_use]
User:      [tool_result, cache breakpoint]
Assistant: [thinking 2] [text]
User:      [text, cache breakpoint]
```

As processed:

```text
User:      What's the weather in Paris?
Assistant: [tool_use]
User:      [tool_result, cache breakpoint]
Assistant: [text]
User:      [text, cache breakpoint]
```

Each assistant message lost its thinking block because the closing user message isn't a tool result. That difference is thinking stripping, the default on Claude Haiku 4.5 and on Claude Sonnet 4.5, Opus 4.1, Opus 4 and Sonnet 4 wherever those are still served.